**Moving to an unrelated task in Claude Code without losing the old session**

Leftover conversation from a finished task keeps consuming tokens with each new message you send in Claude Code. The fix is to begin fresh between unrelated tasks with `/clear`. If you expect to come back to the earlier work and you are in the terminal, label the outgoing session by running `/clear <name>`; afterward, `/resume` takes you back to it.